**Q: If I use Claude Code with just an Anthropic API key, what do I give up compared with signing in to claude.ai?**

A group of Claude Code features requires signing in with a claude.ai account. Neither an Anthropic Console API key nor a third-party provider can reach them:

- Cloud sessions and Claude Code on mobile
- Cloud scheduled tasks (`/schedule`)
- Ultrareview
- Remote Control
- MCP events
- The Chrome extension
- Computer use
- Artifacts, on Pro, Max, Ultra, Team, and Enterprise plans
- Voice dictation
- The `/access` and `/eval-builder` commands

Code Review, PR Steward, and Claude Approvals also need the claude.ai sign-in, on Team and Enterprise plans. Claude Code Desktop needs it too, with a partial exception: Claude Desktop on 3P can run the Code tab with a Console API key.